**Whom to ask about credits or spend caps**

Suppose you own an organization in Claude for government and need more credit in the billing account that funds it, or you have a question about a spend cap placed on your organization. Funding is arranged with Anthropic at the tenant level, and caps cannot be changed from your Billing page. The people who handle both, and the ones to contact, are your tenant administrators.